**Q: While building on Zoom Contact Center I keep finding that one page shows a method one way and another page shows it differently. Is that kind of mismatch a known thing, or am I misreading something?**

It is a known thing. The versioning reference for Contact Center in the partner-built Zoom plugin, part of Anthropic's knowledge-work-plugins repository, lists four known drift patterns. The shape of an API can drift between the docs and the generated references. Legacy snippets can show old method signatures. Event naming or style can differ between product surfaces. Finally, deprecated callbacks can be preserved for backward compatibility while newer signatures replace them. The reference gives an iOS deprecation as a notable case: `onService:error:detail:` is deprecated, and `onService:error:detail:description:` is preferred.